Carta Healthcare's extraction pipeline for answering clinical registry questions has two phases, as described in Anthropic's case study. In the first, Claude Haiku 3.5 and Claude Sonnet 4 extracted relevant information from medical documentation, covering structured data and unstructured clinical notes. In the second, Claude Sonnet synthesized all the extracted evidence, scoring and ranking it, to formulate suggested answers. The case study says the approach improved accuracy and reduced the validation burden for abstractors, the trained staff who pull registry data from records.